**`base64.b64encode` for Message Batches images**

`base64.b64encode(binary_data)` is the Python call that encodes a local image's bytes for a base64 image block in a Message Batches API request. Before it, open the file in binary mode with `"rb"` and read its bytes. After it, call `.decode("utf-8")` on the encoded output to obtain a string, which is what the image block's `data` field receives. The function below wraps those steps.

```python
import base64

def get_base64_encoded_image(image_path):
    with open(image_path, "rb") as image_file:
        binary_data = image_file.read()
        base_64_encoded_data = base64.b64encode(binary_data)
        base64_string = base_64_encoded_data.decode("utf-8")
        return base64_string
```